**One rule that covers merges, pushes and arbitrary programs**

The commands `git merge main`, `git push origin main` and `git -c core.fsmonitor=<script> diff main` do very different things, and in the last one `-c` has git execute a program of your choosing. A single Claude Code permission rule matches all three when its wildcard occupies the place of the subcommand and any preceding options, while a plain `git log` falls outside it. That rule is `Bash(git * main)`, and Claude Code warns at startup if it appears as an allow rule.